Claude Frontier Academy admits participants by nomination only, and Anthropic sets a high bar for every program in it. The programs are designed by Anthropic practitioners and grounded in real work. Participants learn in small cohorts alongside peers from other leading organizations, and the training leads to an Anthropic credential that, in Anthropic's words, "proves capability."